**Screening on fewer tasks without dropping the hard ones**

Running every mix of Claude model, effort and thinking on a complete eval is costly, so an initial round uses only part of it. That part keeps the hardest tasks, is stratified, and is large enough to support whichever latency percentile the search measures. It is also fixed beforehand in the written decision rules, so it is not picked after results are seen. In a measured latency search on the Claude API, this round is the quick first pass.